Signed assertions are ready, but the model proxy at an event-ticketing company turns them away: it wants access tokens from the company's OAuth server. The developer of the seat-change agent was about to make the signing service perform that swap itself.

A self-hosted Claude Managed Agents server can do the swap. With the `gateway` provider and `inference.credentials.supplier: oauth_exchange`, the `inference.credentials.exchange` settings trade the callback's assertion for a token. An exchange requires two of them: `token_url`, the OAuth token endpoint, and `grant_type`, the value the server sends as `grant_type`. The optional `scope` holds the requested scopes, separated by spaces. `encoding` chooses how the request is encoded, `form` (the default) or `multipart`.

```yaml
inference:
  credentials:
    exchange:
      token_url: "https://auth.tickets.example/oauth/token"
      grant_type: "urn:ietf:params:oauth:grant-type:jwt-bearer"
      scope: "models.read models.invoke"
      encoding: form
```

The scope names above are examples; use those that your OAuth server defines.